**Q: Does the transcript vanish by itself when an async tools session is done? I thought zero data retention covered that.**

It stays. Sessions in Claude Managed Agents are stateful resources, and their transcripts persist until you delete them. That includes sessions that use async tools, the beta feature that lets the agent keep working while its tool calls run.

Async tools in Claude Managed Agents are not eligible for zero data retention (ZDR). A single exception exists, which is self-hosted Managed Agents under Legacy ZDR. If your setup doesn't fall under that exception, ZDR does not apply to these sessions, and deleting is how a transcript gets removed.